HumanLayer conducted extensive customer discovery through Q1 2025, talking with dozens of engineering teams that were building AI agents. Dexter Horthy summarized what they found: "Every team had rolled their own agent architecture." The company concluded that building a better API would not be enough, and that it needed to help establish the patterns and principles that would let the agent ecosystem mature.